Deleting one particular user is the cleanup step that follows any testing of a Keycloak realm set up for a self-hosted Claude Managed Agents deployment's workload authorization grants. An ordinary agent's user holds only the roles of that agent's scopes. This user is added by the same procedure but holds the role of every scope, which puts all of those scopes in the hands of whoever can start the agent's sessions. The user in question is the one that belongs to the test agent.